Long responses from the Claude API take time in proportion to their token count divided by output speed, and a team can attack that ratio without raising its bill by generating fewer tokens. Thinking tokens count here whether or not they are displayed. Trimming output can alter answers, so it must be checked against an eval before being called a win. The alternative that moves this part of the wait by spending more money is fast mode, and it should never be presented as the only choice.